**The optional GET SSE stream in the 2025-11-25 specification**

The GET SSE stream of the Streamable HTTP transport is optional. In the 2025-11-25 Model Context Protocol (MCP) specification, a server MAY send JSON-RPC requests and notifications on it, and these SHOULD be unrelated to any concurrently running client request. SEP-2260 (2026-02-16) observed that, although the stream allowed unsolicited requests, MCP server authors could not rely on it because its use was entirely optional.